**Q: Help! Claude won't open a file that definitely has none of our blocked labels. What's going on?**

With sensitivity label blocking (beta, Claude Enterprise plans), Claude also blocks content when it can't determine the Microsoft Purview label. Check whether the file is encrypted, password-protected, or damaged. Then ask your Microsoft 365 admin whether the required SharePoint and Purview settings are on, such as co-authoring for files with sensitivity labels and PDF support.

Two refusals are by design in the Microsoft 365 connector. OneNote, Loop, and Whiteboard items are always refused while your list has at least one label. Claude also can't replace a file's content when Microsoft reports any label on it, blocked or not, because replacing the content could remove the label.